When a shopper searches for shoes, a commerce agent should already have their sizes and brand preferences, fetched for that turn by the same signals that pre-load a skill. Facts nearly every request depends on, like a default store, a fulfillment preference, or an operator's store and role, stay in context permanently, and the remainder is reachable through a lookup tool. Being per-user, memory belongs in the request's session segment, after the cache breakpoint that ends the global segment shared by all sessions. These three read layers come from Anthropic's September 2, 2026 commerce agents guide.